At the top of every termination review memo goes a work-product header, and its content depends on the role of the person using the plugin. Claude is told to take it from the `## Outputs` heading of the employment-legal plugin's CLAUDE.md configuration. For the memo's layout, Claude should follow the seed termination memos that the configuration references, if one is available. Both requirements come from termination-review, a skill in Anthropic's claude-for-legal repository, which says "The work-product header is always first."